A support conversation in the freeform breakout of Anthropic's Agent SDK workshop is stored as a `thread` array of messages, each carrying `from`, `at` and `body` fields. The thread sits inside a ticket object whose `id` starts with `T-` and whose `customer_id` starts with `C-`:

```json
[{"id": "T-...", "customer_id": "C-...", "subject": "...", "status": "open", "priority": "...", "thread": [{"from": "...", "at": "...", "body": "..."}]}]
```

Tickets in this shape are saved as `tickets.json`, which the `support` tool category uses.